**A conversation at the report screen**

Priya and Tomás maintain a Claude API app that decides whether a forum post is off-topic. They built its eval with `/claude-api build-eval` and are comparing the current prompt with a rewrite.

**Tomás:** The rewrite has higher accuracy. Can we ship it?

**Priya:** Not on that number alone. Our dataset has labeled positives, the off-topic posts, and labeled negatives, the posts that belong. With both kinds present, one pass-rate is the wrong summary. This is classification, so we read the confusion matrix.

**Tomás:** Which figures does that give us?

**Priya:** On the positives, precision and recall. On the negatives, specificity. Then the false-positive rate and overall accuracy, each reported separately.

**Tomás:** And what could accuracy be hiding?

**Priya:** A trade. The rewrite could be flagging fewer posts, buying precision with recall, or it could have moved the false-positive rate. A single figure shows neither. That is why every one of those metrics has its own report column: we see the tradeoff and decide which side we care about.

**Tomás:** Recall did drop. I would rather catch more off-topic posts, so this needs another look. Separate question: where is latency? I don't see it here.

**Priya:** Latency is a side-channel metric, something logged per case beside output quality. Those appear only if they were picked and listed in `perf_fields`. Picked ones become columns in the report's full viewer and in hillclimb's status table, the one we see when hill-climbing on the eval. We never picked latency, so neither place shows it.